**Q: I'm curious about the backstory. Did anyone at brand.ai actually live through the brand-consistency problem that they're trying to fix?**

Chelsey Susin Kantor, a co-founder of brand.ai, says she did. In Anthropic's case study on brand.ai, which built its brand management platform on Claude, she described waiting on an agency for a brand book, the document that sets out a brand's guidelines. "At my previous company, we waited almost two years for our agency to create a brand book," Kantor said. During that wait, by her account, exhausted teams worked around the clock across time zones, "armed with nothing but a logo and a name, desperately trying to maintain some thread of consistency."